# Environments and sessions in Claude Managed Agents: what lasts and what can be removed

An environment in Claude Managed Agents defines where work runs, either as `cloud` (Anthropic-managed) or `self_hosted` (your infrastructure, via `ant beta:worker`) under `config.type`. A session is one run of an agent there. Many sessions can point at a single environment, yet each gets a fresh container of its own with no shared filesystem. The two objects differ in how they are retired.

| | Environment | Session |
|---|---|---|
| Archive | Becomes read-only; running sessions continue | History is preserved; new events are blocked |
| Delete | Allowed only if no sessions reference it | Removes record, events and sandbox |
| Other limits | `name` unique per organization and workspace | Cannot be archived or deleted while `running` |

Environments can also be listed and retrieved, but they are not versioned, so edits have to be logged by whoever makes them.

Deleting a session leaves its environment intact, along with agents, skills, vaults, memory stores and files you uploaded. Files the session generated are scoped to it and disappear with it. Download those first: the convention is for the agent to write deliverables to `/mnt/session/outputs/`, and the Files API returns them when scoped with `?scope_id=<session_id>`.

A sandbox can also vanish without any deletion. It is checkpointed whenever the session goes idle (filesystem, installed packages, files), and a `user.message` resumes it, but that state is held for 30 days counted from the sandbox's creation, however active the session has been. Past that point a resume begins on a fresh sandbox, while conversation history stays until deleted. Important work belongs in outputs for that reason.